During a code review at a ferry-booking company, someone spots `output_format` and a beta header in the service that turns timetable notices into JSON. A newer service in the same repository uses a different field, and nobody remembers why.

Both use structured outputs, the Claude feature that makes responses conform to a schema. On January 29, 2026, structured outputs left beta on the Claude API, and the parameter moved:

```
before: output_format
after:  output_config.format
```

From that date no beta header was required on the Claude API. Existing beta users could keep sending the header during the transition period. The older service should move its setting to `output_config.format` and drop the header.

One exception matters if the company also calls Claude through a cloud platform: structured outputs remained in beta on Amazon Bedrock and Microsoft Foundry at that release.